**Could you walk me through what happens after someone types a slash command to my Zoom bot? I can't tell where their text ends up.**

Their text arrives in `payload.cmd`. The Team Chat skill in the partner-built Zoom plugin, part of Anthropic's knowledge-work-plugins repository, describes the chatbot lifecycle as a short chain. A user types a `/command`, and your webhook receives the `bot_notification` event. The user's input is in that event's payload under `cmd`. Your app processes the command and then answers by calling `sendChatbotMessage()`, the skill's helper for posting a bot message.

```
User types /command → Webhook receives bot_notification
                            ↓
                     payload.cmd = "user's input"
                            ↓
                     Process command
                            ↓
                     Send response via sendChatbotMessage()
```